Devon, in-house counsel at a software company, spends most days reviewing contracts and never finds time to go looking for tools that might help. He would prefer suggestions to come to him. In the legal-builder-hub plugin of Anthropic's anthropics/claude-for-legal repository, that job belongs to this command:

```
/legal-builder-hub:related-skills-surfacer
```

It recommends community skills worth trying based on recent activity in the user's other plugins, and it nudges the user when they are doing something the community has a skill for. The nudges are optional. At the end of setup, the plugin's cold-start-interview skill has Claude ask: "The related-skills-surfacer will nudge you when you're doing something the community has a skill for. Want that on or off?" Devon says on; a colleague who dislikes interruptions can say off.